**How do I build the baseline index for the Contextual Retrieval cookbook?**

*Beginner here. I've defined the guide's `VectorDB` class in my Python notebook, but I'm unsure how to get the sample codebases into it or how to tell that it worked.*

The Claude Cookbook's Contextual Retrieval guide (September 2024) does it in three steps: read the pre-chunked dataset, create a database named `base_db`, and load the data into it.

```python
with open("data/codebase_chunks.json") as f:
    transformed_dataset = json.load(f)

base_db = VectorDB("base_db")
base_db.load_data(transformed_dataset)
```

`VectorDB` is the guide's in-memory vector database, which embeds chunks with Voyage AI. On a first run, progress bars appear for processing and embedding, and the dataset of 9 codebases yields 737 chunks. The final line printed is `Vector database loaded and saved. Total chunks processed: 737`.